**Tool types allowed in a `tool_definition`**

`tool_definition`, the by-value wrapper in a `tool_addition` block, accepts custom tools as well as Anthropic-defined client tools and server tools. Two are excluded while the feature is in beta on the Claude Messages API (`inline-tools-2026-09-15` header): the computer use tool and the browser use tool. A message that defines either of them gets a 400 error stating that they can't be defined this way. Both can still be introduced mid-conversation if they are declared in `tools` and added by reference.